No Claude model has cross-session memory stores at anything beyond beta status: `claude-opus-4-5-20251101` and `claude-fable-5-2` are both in beta for this feature, as is every other supported model. A memory store keeps information such as user preferences available to an agent after its session ends. Whichever supported platform a developer uses, whether the Claude API or one of the three cloud offerings, the API that supplies the feature is the Managed Agents API.